# Rollout briefing: MCP skills for a Team or Enterprise organization

**What is changing.** On January 21, 2027, MCP skills turn on by default for Team and Enterprise plans. The feature, called Skills over MCP, lets an MCP server offer skills to Claude Code in addition to its tools.

**Where skills can come from.** Review all three origins: claude.ai connectors, servers that developers add themselves, and servers that arrive with plugins.

**Versions to check.**

| Skill origin | Minimum Claude Code version |
| :- | :- |
| MCP skills in general | v2.1.331 |
| claude.ai connectors | v2.1.347 |

**What developers will see.** The permission mode decides what happens when Claude tries to load an MCP skill. Developers in Manual or `acceptEdits` mode get a prompt. Those in auto mode mostly don't, because the classifier replaces most prompts, and it reaches its decision without reading the skill.

**How to require a person's approval.** An ask rule, or the **Restrict to Always ask** option, makes Claude wait for approval on every load of a skill. The requirement applies in auto mode, plan mode, and `bypassPermissions` mode too. For a server named `docs`, adding `Skill(mcp__docs__*)` to `ask` produces a prompt each time Claude loads one of its skills.

**The gap to explain to the team.** Those controls govern loads that Claude initiates. A skill can load with no approval when a developer types its command at the prompt or sends the command over Remote Control. To block the `docs` server's skills entirely, typed commands included, put `Skill(mcp__docs__*)` in `deny`.